Priya, a contracting specialist, is asked by her director where the money for the agency's Claude usage actually sits and how it gets replenished. She had assumed someone on the IT team created the fund and topped it up by hand.

In Claude for Government, that fund is called a **billing account**. It is a funding pool that Anthropic sets up for the tenant, and it holds a dollar balance of credit. Credit gets there through purchasing: Anthropic adds it to the account as part of the agency's procurement. So Priya can tell her director that Anthropic both establishes the account and adds the credit, and that more credit comes through the procurement process. A tenant administrator can check the account's available balance on the Billing page, whose tab appears when credits apply to the tenant.